A collector on `localhost` may receive telemetry from the Claude for M365 add-in (Excel, PowerPoint, Word, or Outlook) in one browser and nothing in another, because only some browsers allow requests to the user's own machine over plain HTTP. Most other unencrypted addresses are blocked by the browser. The cause in these cases is the `http://` scheme in `otlp_endpoint`, the setting that holds the OpenTelemetry collector's base URL, which should begin with `https://`.